**Q: Does stitching the segments together in QuickDesign's UGC pipeline degrade the video?**

Normally it doesn't. The QuickDesign plugin's UGC video pipeline states that every segment shares 1080×1920, 24fps, H.264 and AAC, so concatenation is mux-only (streams are copied, not re-encoded) with zero quality loss.

```bash
quickdesign video concat <seg1.mp4> <seg2.mp4> <segN.mp4> -o <final.mp4>
# OR raw ffmpeg fallback:
# printf "file '<seg1.mp4>'\nfile '<seg2.mp4>'\n…\n" > /tmp/concat.txt
# ffmpeg -y -f concat -safe 0 -i /tmp/concat.txt -c copy <final.mp4>
```

One exception applies. If a segment was forced to a different resolution, such as a 720p fallback caused by a credit shortage, the pipeline uses the `concat` filter with a re-encode instead.